Each time a customer books a Zoom consultation, Aisha's scheduling app is supposed to sign up for notifications about that one appointment. She has spent an afternoon hunting for the call that switches them on per booking.

The design will not work with webhooks or WebSockets. The partner-built Zoom plugin for Claude (anthropics/knowledge-work-plugins) warns in its guide "Retrieve Meeting Details and Subscribe to Events": "You cannot dynamically subscribe to webhooks/WebSockets for a single meeting". These subscriptions are configured at app creation time in the Zoom Marketplace portal, and they receive events for all meetings in the account. Her code has to filter events by meeting ID. In practice she keeps a record of the booked meetings, as the guide's example does:

```javascript
trackedMeetings.add(String(meeting.id));
```

Her handler then processes events only for stored IDs. The example advises using Redis or a database for this record in production.